The only security engineer at a young fintech company cannot find experienced investigators to hire, and each suspicious alert eats most of her afternoon. She asks whether expert investigation methods have ever been reproduced by software with results someone has measured.

Anthropic's November 2025 article "Building AI agents for startups" points to eSentire, a managed detection and response provider protecting critical infrastructure in 80+ countries. eSentire uses Claude to replicate the investigative processes of its elite SOC (security operations center) analysts. The article reported 95% accuracy, analysis compressed from 5 hours to 7 minutes, and a 99.3% threat suppression rate. Anthropic places eSentire under accessing expertise that's hard to hire, arguing that AI agents provide expert-level analysis and decision-making that could otherwise take months to find.